**Why a recurring Claude run may pause or skip a tool**

A weekly readout from Claude that sits waiting, or that completes without using one of its tools, may have hit an approval request. Both outcomes are possible when a tool reached through a connector (Claude's link to a service such as HubSpot or Google Drive) needs your go-ahead partway through. This behavior applies to scheduled tasks, the jobs Claude runs on a regular schedule.